**The operator's tests of workload authorization grants**

The operator's tests for a self-hosted Claude Managed Agents deployment try only two of the authorization server's checks on workload authorization grants, the JWTs traded for access tokens. They exercise `agent_id` and `scope`, and expect `invalid_grant` and `invalid_scope`. The administrator confirms the untested checks in the server's configuration. A self-signed grant or client assertion must fail on its signature.